A technical writer must document a library after its move from Python to TypeScript, and she wants to see how far public names can drift between two ports of the same file.

Row 14 of the run1-toml difference report, in Anthropic's code-migration-kit-with-claude-code, gives her a comparison of API surface for toml 0.10.2's `encoder.py`. Translation A, which followed the rulebook, preserved all names and classes. It kept the `_dict: DictFactory` parameter and `TomlPreserveInlineDictEncoder`, and it carried `TomlNumpyEncoder` and `TomlPathlibEncoder` as documented shims.

Translation B, the scratch baseline, made four kinds of change. It dropped the `_dict` parameter, dropped the numpy and pathlib encoders, renamed `TomlPreserveInlineDictEncoder` to `TomlPreserveInlineTableEncoder`, and made constructors take options objects. Documentation written for the Python names would line up with A, while B's surface would need those changes described.